**Review Replies for Etsy: what the plugin contains**

Review Replies for Etsy is a plugin in the Claude marketplace, listed at claude.com/marketplace/plugins/review-replies-for-etsy. It is made for people who sell on Etsy and want to answer their reviews in their own voice. The listing describes four jobs: Claude reads the seller's recent reviews, drafts a polite answer for each one, helps with bad reviews, and shows what buyers praise or complain about most.

Two kinds of component come with the plugin. The first is a connector, meaning a link to an outside service. This one is named Makebox, and it connects to `mcp.makebox.ai`. The second is a set of skills, each covering one named task and each described with the situations it is meant for. There are five:

1. `buyer-follow-ups`
2. `handle-bad-review`
3. `reply-to-reviews`
4. `review-patterns`
5. `use-reviews-in-listing`

The skill closest to the plugin's title is `reply-to-reviews`. Its description says that it drafts public replies to Etsy reviews, and it sets two conditions on the wording: the reply is written in the seller's voice, and it is written in the buyer's language. The skill is meant for a seller who wants to answer reviews, respond to them or thank buyers for them. It also covers the case in which the seller pastes in a review and asks for a reply to it.